**Decision Guide: Choosing a Permission Policy in Claude Managed Agents**

A permission policy decides whether a tool call in Claude Managed Agents runs straight away or waits for approval.

**Is the tool a custom tool?** Then no policy applies. Policies cover tools the server executes, meaning the prebuilt agent toolset and MCP toolsets. The developer gates custom tools.

**Can the call run without confirmation?** Use `always_allow`, the agent toolset's default.

**Must a person review every call?** Use `always_ask`, which pauses until the client sends `user.tool_confirmation`. MCP toolsets start here so that newly added MCP tools cannot run unapproved.

**Should the server judge each call?** Use `{"type":"auto"}`, which no toolset has unless it is set. The server weighs the tool, its input and the session so far, then runs the call, denies it, or pauses exactly as `always_ask` does. A denial gives the agent an error tool result that the client cannot override. A call judged safe executes before anyone sees it, so `auto` does not replace `always_ask` where human review is required.

**Does one tool need stricter handling?** Put the general rule in the toolset's `default_config.permission_policy` and the exception in `configs[].permission_policy`, for instance allowing everything while setting `always_ask` on `bash`.

**Handling a pause.** An `agent.tool_use` or `agent.mcp_tool_use` event is followed by `session.status_idle` with `requires_action`, and the ids appear in `stop_reason.event_ids`. Answer each id with a `user.tool_confirmation` whose `result` is `"allow"` or `"deny"`, optionally adding `deny_message`. Undetermined `auto` calls follow this same path.

**Checking what happened.** Every such tool-use event has `evaluated_permission`: `allow`, `ask` or `deny`. Most also have an `evaluation` object naming the responsible policy, plus, under `auto`, a `reason_code` such as `indeterminate` or `high_risk`. A confirmation sent for anything other than an `ask` event returns a 400.